**A command errors out mid-run. With the autonomy system prompt, should Claude Fable 5.1 hand control back to me or try again?**

It should try again. Anthropic's autonomy block for Claude Fable 5.1, which goes in the system prompt, permits a turn to end for two reasons only: the task is complete, or the model is blocked on input that only the user can provide.

Before ending a turn, the model is told to check its last paragraph. If that paragraph is a plan, an analysis, a question, a list of next steps, or a promise about work not yet done, it does that work now with tool calls. Retrying after errors and gathering missing information itself are explicitly included. A long context or a long session is not a reason to stop either.